**Incognito chats and Claude Science**

An Incognito chat in Claude doesn't let Claude create files or run code. If Claude isn't using the Claude Science plugins (beta) and the chat is Incognito, start a new chat that isn't. Starting a new non-Incognito chat is also what to do when Claude says that some of Claude Science isn't available in the current chat.